"Will we have to redo authentication when we migrate?" asks the lead of a subtitle-translation service that is moving from EC2 instances to ECS tasks and calls the Claude API from both.

With Workload Identity Federation through AWS STS, one integration serves both, and Lambda and EKS as well. `GetWebIdentityToken` relies on the ambient AWS credentials of the workload and returns an OIDC token, signed by AWS, that asserts the caller's IAM identity. This Python function fetches it with `boto3`:

```python
import boto3

def get_sts_web_identity_token() -> str:
    sts = boto3.client("sts", region_name="us-east-1")
    resp = sts.get_web_identity_token(
        Audience=["https://api.anthropic.com"],
        SigningAlgorithm="RS256",
        DurationSeconds=300,
    )
    return resp["WebIdentityToken"]
```

The client is pinned to a region because the API is available only on regional STS endpoints. The Anthropic Python SDK accepts the function as `identity_token_provider` in `WorkloadIdentityCredentials`.